A developer making a screenwriting tool wants a live size indicator for the draft that gets sent to Claude. Having heard that `tiktoken` gives bad numbers for Claude, he swaps in the `gpt-tokenizer` package and assumes the problem is solved.

Changing packages does not fix it. Any token estimate from `tiktoken`, `gpt-tokenizer`, or a similar tokenizer is wrong for Claude. For a sense of scale, `tiktoken`, which is OpenAI's tokenizer, undercounts Claude tokens by roughly 15-20% on typical text.

An accurate count comes from the Claude API's `count_tokens` endpoint, `POST /v1/messages/count_tokens`. His backend can call it through the Anthropic TypeScript SDK, using the same model ID that processes the script:

```typescript
const model = "claude-opus-5-6";
const messages = [{ role: "user", content: draftText }];
const resp = await client.messages.countTokens({ model, messages });
console.log(resp.input_tokens);
```